"Not executed: an earlier action in this turn failed." is the exact text that Claude's browser use tool requires in the answer to a call you skipped because a previous call in the same turn failed. The answer is a `tool_result` that also sets `is_error` to true and repeats the call's `toolset_name`. With the beta browser toolset in the Python or TypeScript SDK, the tool runner (the helper that runs the agentic loop) sends an identical answer, and a manual loop has to build it.

```python
NOT_EXECUTED = "Not executed: an earlier action in this turn failed."
```